To control where a website's bot first routes visitors without redeploying code, the advice is to rely on the campaign embed snippet. When individual pages need their own behavior, the methods `show()`, `hide()`, `open()` and `close()` are the recommended tools. Both pieces of guidance come from the website campaign entry scenario for Zoom Virtual Agent, which the virtual-agent skill of the partner-built Zoom plugin for Claude describes in the anthropics/knowledge-work-plugins repository.